Reg Monitor, the regulatory-feed Managed Agent template in Anthropic's claude-for-legal repository, is deployed by exporting two environment variables and running the deploy script with the slug `reg-monitor`:

```bash
export ANTHROPIC_API_KEY=sk-ant-...
export GDRIVE_MCP_URL=...
../../scripts/deploy-managed-agent.sh reg-monitor
```

The template also ships `steering-examples.json`, which holds three example steering events. The first is the one used by the default weekly sweep. The remaining two cover a targeted deep check on a specific development and gap analysis on an item that has been flagged.